Breakpoint placement for prompt caching in a multi-turn Claude API agent has a recommended form with two parts. One explicit breakpoint, positioned by the developer, goes on the static system prefix, the part of the prompt that does not change between turns. Top-level automatic caching covers the conversation tail, the latest turns. The second part holds only where automatic caching is available.